Some matching logic for a verified JWT cannot be expressed with the structural fields of an Anthropic federation rule, and non-string claims are one case. For this, the Anthropic Terraform provider's `anthropic_federation_rule` resource accepts a CEL expression in the `condition` attribute of its `match` block. The only variable available to the expression is `claims`, and its result has to be a boolean. Supplying a constant-true expression, `true` for instance, gets a 400 rejection.